**Doesn't the browser toolset in the Anthropic Python SDK block bad URLs out of the box?**

No. The SDK ships no URL policy for `browser_toolset_20260801`, and when the `url_policy` option is unset, calls to the `navigate` member tool are not checked. Supply your own before you run a driver against anything other than a throwaway browser profile.

A `url_policy` is a callable of the form `(context, url) -> None` that checks the address of each `navigate`. An exception from it refuses the call.

Be clear about its reach, too. The policy is given only the address the model asks to open. Redirects, subresources and navigations that a page starts by itself never pass through it, so your driver has to intercept those requests.